Nadia's analytics agent connects to a server that generates its instructions on the fly. Her size check breaks, because the place where she expects a file list holds a single word:

```json
"resources": "dynamic"
```

SEP-2640, the MCP Skills Extension proposal (created 2026-04-23, status Final), defines this marker for skills whose content is generated so that stable digests cannot be published. Such an entry offers nothing to count, so the usual check of entries and sizes before retrieval is unavailable. A host, here Nadia's agent, MAY decline to load these skills, which offer no content integrity. If it chooses to load one, it applies the total-size limit of 16 MiB (16,777,216 bytes) to what it actually retrieves, and it MAY stop loading the skill once that limit is reached. A running byte total per skill does the job.